An agent design that depends on pulling content from a URL or looking things up online needs a platform check first. In Claude Managed Agents those jobs belong to `web_fetch` and `web_search`, two built-in members of the agent toolset. One platform supports the toolset in beta for all models while leaving out exactly this pair, and that platform is Amazon Bedrock.